`result` is the field on `workflow_run.status_ended` that records the outcome of a dynamic workflow run in Claude Managed Agents (beta). It is a union on `type` with these shapes:

```
{"type": "completed"}
{"type": "error", "error": {"type": ..., "message": ...}}
{"type": "stopped"}
```

Only the `error` shape has a nested `error` object. The set of `result.type` values can grow, so code should treat an unknown value as a run that ended some other way.